A freelance translator named Tomás reads that Claude can take on longer tasks through Claude Cowork. He looks for a Cowork switch in his message box, finds none, and wonders whether his subscription leaves it out. Two checks settle the question. The first is the plan: Cowork comes with Pro, Max, Ultra, Team, and Enterprise. The second is the message box. When it offers no separate **Chat** and **Cowork** options, the two have been combined, so there is nothing to switch on. In that combined setup, Cowork's ability to carry work between devices covers every conversation. If Tomás is on Pro, any conversation he starts on his laptop can be continued in a browser or in the mobile app.